**Q: Does Anthropic's life sciences adoption index look at people and teamwork, or just technology?**

People and teamwork are scored too, including through change management and cross-functional collaboration. In the Life Sciences AI Adoption Index from Anthropic's Enterprise AI Transformation Guide for Life Sciences, change management rises from initiatives that stall due to scientific skepticism or IT friction, through mixed adoption where scientists use AI tools inconsistently, to proven change management with high trust among researchers and compliance teams. Cross-functional collaboration begins with R&D, regulatory and manufacturing operating in silos, advances to regular cross-functional meetings with shared goals emerging, and reaches integrated teams across discovery, clinical, CMC (chemistry, manufacturing and controls) and regulatory affairs.